A sheet-music app explains tricky passages to piano students through the Claude API. After a popular teacher recommends it, two problems arrive together: requests get throttled after school hours, and the month's spending is closing in on its ceiling. The developer assumes that these need two separate support tickets.

One button handles both. On the Rate limits page of the Claude Console (platform.claude.com/spending/rate-limits), **Request tier increase** asks for higher rate limits, which govern usage over a period of time, or for a higher monthly spend cap, the most an organization can spend on the API in a calendar month.

When the matter can't wait, the developer should contact Anthropic support at support.claude.com, since support can raise limits as well. On Claude Platform on AWS the button is named **Request higher limits**, and Claude Models on Google Cloud (Anthropic managed) has its own instructions for requesting more.